**Questions and Answers on Claude for Legal**

**What is Claude for Legal?**
It is the GitHub repository anthropics/claude-for-legal, which gathers reference agents, skills and data connectors for the legal workflows that its authors say they see most.

**Which areas of practice does it cover?**
The README lists in-house commercial, privacy, product, corporate, employment, litigation, regulatory, AI governance and IP work. Law school clinics and students are included too, as the learning side of the practice.

**Which outside systems can it connect to?**
Its data connectors are MCP connectors. For general productivity they cover Slack, Google Drive and Box. For legal-specific systems the README names Ironclad, DocuSign, iManage, Everlaw and CourtListener, followed by "and more."

**If a skill raises a risk flag or characterizes a case, is that Anthropic's opinion on the law?**
No. According to the README, the plugins do not represent Anthropic's legal positions. Checklist items, suggested frameworks, risk flags and characterizations of case law or regulatory guidance exist to support the reviewing attorney's own analysis. None is a statement of Anthropic's view of the law.

**Who answers for the legal positions in the finished work?**
The attorney does. The README puts it this way: "The attorney using the plugin — not the plugin, and not Anthropic — is responsible for the legal positions taken in their work product." It also cautions that in many of these areas the law is unsettled and evolving.